**Ruby's tool runner shortcut returns every message**

Developers coming from the Python SDK, where `until_done()` gives one final message, should expect a different result in Ruby. Running Claude's tool-use loop in one call with the Anthropic Ruby SDK's beta tool runner produces a collection of all messages. The method that does this is `run_until_finished`. In the sample, `client` is an `Anthropic::Client` and `GetWeather` subclasses `Anthropic::BaseTool`.

```ruby
runner = client.beta.messages.tool_runner(
  model: Anthropic::Model::CLAUDE_OPUS_5_6,
  max_tokens: 1024,
  tools: [GetWeather.new],
  messages: [{role: "user", content: "What's the weather like in Paris?"}]
)

all_messages = runner.run_until_finished
all_messages.each { |msg| puts msg.content }
```